Seeing one task's answers at several effort settings side by side lets a person judge how quality shifts as Claude API cost drops, even when no automated scoring exists. Producing that view takes the usual matrix of configurations, run without pass rates. The arrangement is an effort sweep in cost-only mode, and it is worth running when an application lacks an outcome check.